**Code Review: Final Step of a Tool Use Loop (Python, Claude on Amazon Bedrock)**

The change under review finishes a tool use workflow for Claude on Amazon Bedrock, using helpers modeled on Claude Academy's Amazon Bedrock course. The tool is `get_current_datetime`, and `messages` already contains the user's question and Claude's tool request. The submitted code:

```python
add_user_message(messages, run_tools(parts))
text, parts = chat(messages)
```

**Comment on line 1: approved.** The last step of the workflow starts by packaging every tool result part into a user message, and this line does so. The history now runs user → assistant → user, which is the complete sequence the final call requires.

**Comment on line 2: change required.** The call passes the whole conversation but drops the tool schemas, the definitions that tell Claude what each tool is. The final request needs both the complete history and the original schemas. The history still refers to `get_current_datetime`, and without its schema Claude would be confused by that reference and would not understand what the tool does. Corrected version:

```python
add_user_message(messages, run_tools(parts))
text, parts = chat(messages, tools=[get_current_datetime_schema])
```

**Comment on `run_tools()`: please confirm.** The body of this helper is outside the diff. It should deal gracefully with failed tools as well as successful ones. The course's version invokes `run_tool`, the function that executes one tool, within a try block. Each `toolResult` part then carries either `json.dumps` of the tool's output or, if the tool failed, the text of the error.